**Screenshot Cost and Prompt Caching in a Computer-Use Loop**

An agent that controls a computer takes a screenshot on almost every turn. The computer-use-best-practices quickstart, a macOS reference implementation in Anthropic's claude-quickstarts GitHub repository, puts each screenshot at roughly 1,500 input tokens. Thirty turns in, the images alone come to about 45k tokens, and that history is re-sent and paid for on every API call. The demo limits the cost with two mechanisms, prompt caching and image pruning.

Prompt caching lets the API reuse the opening portion of a request, called the prefix. The demo's `loop.py` marks two breakpoints with this setting:

```
cache_control: {"type": "ephemeral"}
```

One breakpoint sits on the system prompt. The other sits on the final tool-result block of the most recent user turn. On the following call the API can serve everything up to that point from cache, which costs less and has noticeably lower latency. Each turn prints a `[usage]` line showing `cache_read` against `in`, so the hit rate is visible.

Caching helps only when the prefix is byte-identical between calls, and this is where naive pruning fails. Under the rule "keep the last N images, replace older ones with a placeholder", a different image is replaced on every turn once the count exceeds N. The prefix changes each time, and the cache misses each time.

The default strategy, `cfg.image_prune_strategy = "interval"` in `computer_use/formatters.py`, avoids this. The number of kept images steps from `cfg.image_prune_min` up to `cfg.image_prune_min + cfg.image_prune_interval - 1` and then drops back. For `cfg.image_prune_interval` consecutive turns the same old images map to the same placeholder text, so the prefix holds still. The run pays for one cache write per interval instead of one per turn.